**Is there a flag for choosing "continue" versus "start over" when a second model retries a refused turn?**

The choice comes from the contents of `messages`. With Resumable Messages on the Claude API (beta, header `resumption-2026-10-08`), after a refusal marked `available_on_other_model`, you have two options:

- End `messages` with all the complete blocks of the turn, including those from the refused response. The other model takes over the turn.
- Send none of those blocks. The other model starts the turn again, and server tools can run again.

If no block completed before the refusal, the other model starts again as well. Both options need the token in `resumption.token`, a `model` that a fallback credit retry allows, no `fallbacks`, and a retry within 5 minutes.